**Q: Who actually operates the model when Claude runs in Microsoft Foundry? I always believed Microsoft takes over the serving once it's on Azure hardware.**

Anthropic operates the service either way. Claude models in Microsoft Foundry come with two hosting options, and what separates them here is whose infrastructure runs inference:

- **Hosted on Azure:** an Anthropic-operated service running on Azure infrastructure.
- **Hosted on Anthropic:** an Anthropic-operated service running on Anthropic infrastructure.

So even with Azure hosting, the inference service is Anthropic's, running on Azure infrastructure. You select the hosting option at the point where you configure the deployment, which is the model instance that you call through the API.